**Not found, replayed, not found again**

Consider this sequence on a message thread, the beta feature of Claude's Messages API: a continue request fails, the SDK thread helper resends the whole conversation in a create request, and the very next continue request gets `thread_not_found` once more. The API might be unable to store that conversation. The helper's reaction depends on how it was created. With no special setting it repeats the full replay on every turn. It drops `thread` instead when `unsupported_request_behavior` is `continue_unthreaded`.